**Q: If I open a random entry in claude-code-playground, will it tell me how it was made, or is it just code dumped in a folder?**

It will explain how it was made. Every entry in anthropics/claude-code-playground has its own `README.md`, based on the template at `_template/README.md`. That README covers what the entry shows, a demo, how it was built, how to run it and its limitations. The part on how it was built names which publicly available model was used, gives the prompts and describes what did not work. There is also a gate before publication: an entry goes through the pre-flight checklist in `_template/PREFLIGHT.md` before it is added to the repository.